The scope of an eval audit report is set by the decision its reader is making. After an eval (a test suite comparing Claude models, prompts or configurations) has been checked for soundness, the report covers the handful of findings that matter for that decision. It is neither preachy nor exhaustive. Listing every deviation from an ideal eval buries the findings that count.